# Decision guide: which content block carries your material in the beta Claude Messages API

A message sent to `POST /v1/messages` can hold content blocks, objects distinguished by their `type`. Choose the block and its `source` from the kind of material you have and where it lives.

**A picture** belongs in a block with `type: "image"`. Its `source` has three forms:

- a base64 source
- a URL source: `type: "url"` with `url`
- a file source: `type: "file"` with `file_id`

**A PDF, a text or a bundle of content** belongs in a block with `type: "document"`, which has five source forms:

| You have | `source.type` | Other fields |
|---|---|---|
| PDF bytes | `"base64"` | `data`, `media_type: "application/pdf"` |
| Plain text | `"text"` | `data`, `media_type: "text/plain"` |
| A string, or an array of text and image blocks | `"content"` | `content` |
| A link to a PDF | `"url"` | `url` |
| A file ID | `"file"` | `file_id` |

**A search result** belongs in a block with `type: "search_result"`. Here `source` is a plain string and not an object. The block also has a `title` string and a `content` array made of text blocks, and it can optionally carry a `citations` config and `cache_control`.

Two distinctions help when the choice is close. Both images and documents can be referenced by `url` or by `file_id`, with the document URL source being the one for PDFs. A document with a `"content"` source can mix text and image blocks, while the `content` of a search result is an array of text blocks.